**Covered Models and data retention on Amazon Bedrock**

Covered Models are a group of Claude models, Claude Opus 5.6 among them, that require 30-day data retention unless you qualify to use them with zero data retention. Your account team can tell you whether you qualify. On Amazon Bedrock, Claude Opus 5.6 runs only in a data retention mode that keeps prompts and responses, such as `aws_review`, unless Anthropic or AWS has confirmed that your account can use the model with zero data retention.